**Sent versus returned: how an outcome event changes on its round trip**

Comparing the outcome event that a client sends with the copy that Claude Managed Agents (beta) echoes back shows where each piece of information comes from. The client writes the statement of the task, for instance a request to build a DCF model for Costco in .xlsx, and places it in `description`. The echoed copy carries an identifier for the outcome, `outcome_id`, along with `processed_at`. The event type in question is `user.define_outcome`, which also needs a `rubric`.